Conversational evidence from Claude Enterprise has to keep its metadata and transparency to be defensible in review. One Claude Compliance API integration addresses this by collecting chats, uploaded files, and projects straight from Claude Enterprise, then mapping, preserving, and processing the prompt and response data automatically. Part of that processing normalizes it into Relativity Short Message Format (RSMF). The platform is RelativityOne, and it serves legal, compliance, and security teams.